An IT administrator at an architecture firm gets two questions in one morning. A project lead wants to know whether the build-an-app-by-chatting feature in Claude works on the company's business subscription, and a site supervisor asks whether it reaches his phone.

Both are answered by updates that Anthropic added to its June 25, 2025 announcement of AI-powered artifacts. Artifacts are apps, tools and games that Claude creates from a described idea, and the announcement introduced embedding AI capabilities in them. The update dated July 21, 2025 noted availability on the iOS and Android apps. Ten days later, the update dated July 31, 2025 noted availability on Team and Enterprise plans. The administrator can tell the supervisor that iOS and Android were added on July 21 and tell the project lead that Team and Enterprise followed on July 31.